**`bucket_width` and its successor**

`bucket_width` is the time-bucket parameter of the legacy Claude Enterprise reports, defaulting to `1d` on `usage_report` and `cost_report`. The beta Usage and Cost Analytics API renames it `time_bucket_width`, keeps the same values, and makes it optional with no default. Two rules are tighter in the newer API. Sending `time_bucket_width` requires `ending_at`, which `usage_report` and `cost_report` treated as optional. A request with `1m` buckets may cover at most 24 hours, where those two legacy endpoints allowed up to 31 days.